**Checking your SDK version before requiring approvals**

You plan to make a Claude Managed Agents tool wait for approval by setting its `permission_policy` to `always_ask`, or to switch it to `auto`. If SDK code executes that tool for you, look at the installed version first. An older release can run all calls, denied ones too, whereas the latest keeps an `ask` call on hold until your `user.tool_confirmation` is sent and supplies types for the new fields. The components affected are the session tool runner and the environment worker.